# Troubleshooting Claude Code Review coverage and shutoff

These entries concern the Code Review settings in **Organization settings > Claude Ship** on claude.ai, managed by an Owner or Claude Ship admin. "Covering" a GitHub organization means setting **Review runs** on its row in the **Repositories** table so Claude reviews pull requests across its repositories.

**I can't cover my GitHub organization.**
Check each requirement, because all three must hold. A monthly spend limit has to exist for Code Review or for your Claude organization. The organization has to be on github.com, and personal GitHub accounts don't qualify. The GitHub account you connected to Claude has to be an owner of that GitHub organization.

**The organization is covered, but some repositories aren't included.**
Look at how the Claude GitHub App was installed. If it was installed on selected repositories, Claude reviews those repositories. Change the app's repository access on GitHub to cover the others.

**I can't remove a repository.**
Normally you click **Edit** on the row and choose **Remove repository** at the bottom of the dialog, after which a different Claude organization can set that repository up. Removal isn't possible while the repository's GitHub organization is covered. Turn off that repository's **Code review** switch instead.

**Billed reviews keep starting after I turned Code Review off.**
A Claude Approvals policy can start them even with the repository's **Code review** switch off or the switch under **Review** off. Edit the policy or turn off Approvals to stop them. They are subject to Code Review's spend limit.